Waiting is the whole remedy for a queued Claude Tag session when the environment it runs on is hosted by Anthropic. An admin has nothing to change, because the delay comes from briefly busy capacity or an unusually slow start, and the work normally begins by itself. A session that never comes up is reported separately, with "Session failed to start" posted in the Slack thread. Until that appears, the notice to expect during the delay is "Still waiting for available capacity."